An agency's operations manager, Dana, wants Claude Tag to reach more of the web in two Slack channels. One is the internal strategy channel, and the other is a Slack Connect channel.

For the internal channel, the tool is an environment, the sandboxed compute configuration that sessions run in, which has its own network access setting. Dana creates an organization-shared environment with a more permissive level than the default **Limited access**. She opens the channel's page in Claude Tag settings and picks the new environment under **Advanced > Sessions > Environment**. The same steps on a workspace's page give that workspace broader access.

The Slack Connect channel won't change this way. Where Claude runs with channel-only access, as it does in a Slack Connect channel, the environment set on a scope doesn't apply.